A remote MCP server should be connected to Claude only when the user trusts it. These servers supply services and tools over the MCP protocol and are reached through the Claude API's MCP connector, but they are third-party services that Anthropic neither owns, operates nor endorses. For that reason, each server needs its own review before the connection is made, covering two things: the server's security practices and its terms.